**Two ways Brendan MacLean used Claude on Skyline: browser sessions and Claude Code with recorded context**

Brendan MacLean, principal developer of the Skyline protein analysis software at the University of Washington's MacCoss Lab, first tried Claude.ai in the browser and later moved to Claude Code with a dedicated repository of context. The two setups compare as follows, by his account.

| | Early Claude.ai experiments | Claude Code with pwiz-ai |
|---|---|---|
| Kind of task | Contained problems he could describe without any reference to project code | A limited project, explained well enough to succeed, as for a trainee developer |
| Starting point | Every session felt like starting from scratch | The interaction starts from recorded knowledge of the project |
| Where context lives | In his description of the problem | In pwiz-ai, a repository separate from the codebase |

In the browser, MacLean described a problem, got a response and copied a whole C# file back into his project. "It became very laborious once changes became more incremental," he says.

The blank start reminded him of onboarding new developers. He decided to bring Claude in through Claude Code the same way, "by explaining enough to achieve a successful limited project and produce improved context for the next iteration."

All AI context then went into pwiz-ai. A CLAUDE.md file at its root takes care of environment setup and directs Claude to the relevant documentation; it is the "lay of the land." The expertise is held in skills, an open format for giving agents capabilities and expertise. MacLean keeps the repository apart from the code because context grows at a different speed and applies to all branches and time points. Storing context inside the code repository is also valid, provided it is versioned, maintained and available when needed.